**What Claude can reach in an advisory firm**

A system that an advisor has not connected is out of Claude's reach, and inside a connected one Claude works with the advisor's existing access. The role of system of record does not move: every platform keeps it for the data it holds. For customers on the Team or Enterprise plan, Anthropic's default is not to train its models on their data. These are the data terms Anthropic describes for the Claude for Financial Advisors plugin.